Seeing which form fields in a PDF have been filled, or rearranging pages by eye before a save, calls for a viewer that does more than show the document. One such viewer puts fields and their fill status in a sidebar and supports reordering, rotating and removing pages visually. It also covers moving between pages, zooming, searching, selecting text and going fullscreen. This viewer belongs to PDF Tools, the PDF plugin listed in the Claude marketplace.